Marketing copy is often drafted from an early spec and left unchanged after the product moves on. To catch this, a reviewer reads the product requirements document (PRD) or asks the product manager (PM) whether the product does what the copy says. That check is step three of four in Anthropic's marketing-claims-review skill, from the product-legal plugin in claude-for-legal. Before it come extraction of every factual assertion, comparison and promise (pure puffery is ignored) and then classification and checking of each claim; the output follows it.